A guitar-practice companion occasionally learns that the student's microphone clipped, and the next reply alone should ask for a retake. The developer currently adds an instruction and then deletes it from the history by hand afterwards.

Claude Platform has turn-scoped system messages for this: system messages placed mid-conversation that use `clear_at`. Beta `mid-conversation-system-clear-at-2026-08-21` enables them. They are in beta on the Claude API, Claude Platform on AWS, Amazon Bedrock, Vertex AI and Microsoft Foundry, and on Bedrock and Vertex AI that value must be passed as a beta.

Model support matches mid-conversation system messages. Claude Sonnet 5.5, Sonnet 5.6 and Haiku 5.5 qualify, for example, while Claude Sonnet 5 does not. If the app runs on Bedrock, the Converse API is no option, because it takes no mid-conversation system messages.